A request in a Claude Enterprise product can go through unchecked even with inference hooks turned on. This happens by default when the server that the organization hosts for policy checks is unreachable, responds with an error, or takes too long to reply. The outcome in those three situations is controlled by the setting named "Failure handling."